**`isTokenValid()` is a stub**

`isTokenValid()` in the example TypeScript MCP server for lazy authentication is a placeholder, and a real server for a Claude connector must replace it. The handler calls it on the bearer token:

```ts
const authed = await isTokenValid(token);
```

There are two ways to verify. One is to check the JWT: its signature, that `iss` matches your authorization server, that `aud` equals the `resource` value advertised in your protected resource metadata, and `exp`. The other is RFC 7662 token introspection against your identity provider. It should return `false` for failing tokens, because a thrown error makes the example answer `500`, which doesn't start sign-in.